**I thought my Claude Code session was the only thing touching this artifact. How can a "newer version" be blocking the publish?**

An artifact can be updated from outside the session you're looking at. An editor of the artifact may have published a version, for example, or another of your own sessions may have. When the artifact has a newer version, Claude Code turns Claude's publish away.

If Claude repeats that publish later in the session, Claude Code can stop the repeat and show a red line under the Artifact call that starts with `Not published: Claude sent the same content again after a newer version of the artifact turned it away.` The artifact isn't updated in that case, and nothing is written to the file Claude publishes from.